A 4.8 out of 5 star rating and the top position among education apps on the App Store are the two marketplace results that Anthropic reported for one of its education customers. The app in question was Solvely, a Claude-powered learning companion made by Solvely.ai, and the #1 ranking and the rating appear together in Anthropic's case study of that company.